Descriptive commit messages and a pull request description that links changes to test coverage are what Anthropic says a developer gets, once tests pass, from the prompt "Commit these API changes and open a PR". Before that step comes edge-case testing, with requests such as "Create tests that reproduce this rate limit scenario", "Generate contract tests for schema validation" and "Run tests for authentication refresh during long operations". This test-then-ship workflow for Claude Code appears in Anthropic's October 27, 2025 article "How to integrate APIs seamlessly."